**Applying a deployment after the server paused it**

A Managed Agents deployment run fails, the server pauses the deployment, and the next sync from files is refused. On Anthropic CLI version 2.18.0 and later this is expected: any pause or unpause since the previous apply blocks it, whether a person or the server was responsible. Before overriding, the user should verify that their resources have no other changes, and repeat that check on every occurrence. The override is to run `ant apply` with `--force`.